**Q: A friend at another company showed me an animated product walkthrough she made in Claude and saved as a video. What feature is that, and why don't I have it?**

That sounds like Motion, a beta template for Claude artifacts. It turns your content into animated explainers, charts and walkthroughs, and you can export the result as an MP4 video.

Two things could explain why it's missing. Motion is offered only on Team and Enterprise plans, so other plans don't have it. The defaults also differ: Team organizations get it on by default, while Enterprise organizations have it off by default. If you're on Enterprise, ask an admin to turn on Motion under Templates in Organization settings > Artifacts.